On quiet evenings, a climbing gym's front-desk bot gets a question every ten or fifteen minutes, and its usage logs show the opening instructions being processed from scratch each time. A second, tiny bot for locker codes never shows any reuse at all, even during rush hour.

Two checks explain most surprises like these in Claude prompt caching. The first is timing: calls must fall within the cache lifetime, which is 5 minutes by default. Gaps of ten minutes outlast it, so the front-desk bot misses. A 1-hour duration exists at additional cost, set with `"ttl": "1h"` inside `cache_control`. The second check is size: the content being cached must reach the minimum number of tokens for the model and platform in use. A very short prompt like the locker bot's may fall below it, so the developer should compare its length with that minimum.